`cache_read_input_tokens` on the first real request reveals whether a Claude API cache pre-warm was hit. The check is useful for traffic with extended thinking (`thinking.type: "enabled"`, accepted only on Claude 4.6 and earlier models and Claude Mythos Preview). A `max_tokens: 0` pre-warm cannot carry that setting, so it cannot match the traffic exactly. Whether it still helps depends on where the model renders the thinking configuration in the prompt, and Anthropic's documentation does not give that position per model.